**Q: My coordinator tells its subagent exactly what to do. Since the coordinator works on my behalf, I assumed its instructions count as my approval for `auto` permissions. Is that right?**

No. In a Claude Managed Agents multiagent session (beta), nothing inside a subagent's thread counts as your intent under the `auto` tool permission policy. Your client posts no messages in that thread, and the messages the coordinator agent sends to the subagent are not treated as coming from you, however explicit they are. Intent is taken only from your own events on the primary thread: the text of a `user.message` or the description in a `user.define_outcome`. Put the request there yourself when you want it to count.